Claude Code and Claude Cowork each add a layer on top of the connector permissions of Claude Enterprise custom roles. In Claude Code, Managed Settings policies and connector permissions compose by most-restrictive, so a tool is callable without a prompt only when both allow it. In Claude Cowork, write-capable connector tools pass through one more gate: the organization setting Allow "Always allow" for connector tools, which is off by default and which role grants can't override.